Kenji administers a members-only woodworking forum. Posts sit behind a login, and the signup page has one of those puzzles that blocks bots. His day job uses the Anthropic API, and members have asked him whether Anthropic's collection of training data for Claude reaches past such barriers.

Anthropic says it operates under strict policies and guidelines to minimize the privacy impact on individuals through the training process. Two examples answer his members directly: Anthropic does not access password-protected pages, and it does not bypass CAPTCHA controls, the human-verification checks like the one on his signup page. For data it obtains from other businesses under license, Anthropic undertakes due diligence. Kenji can report that pages behind the forum's password and CAPTCHA are among those Anthropic says it does not access or get around.